**How does Anthropic get access to our bucket for EFS? Do we wire up permissions by hand?**

A setup file handles it. For Enterprise Frontier Safeguards (EFS), in beta on Claude Models on Google Cloud (Anthropic managed), the Claude Console supplies a file that a cloud admin runs. It creates the Google Cloud Storage bucket and a key, and it gives Anthropic access.

The remaining jobs go to other people. An Organization Admin works in the Claude Console to connect the bucket, turn on EFS for each workspace, and attach any key. Once EFS is running, your own reviewers take over the review of Safety Cases.